**Design note: side-channel metrics for an order-lookup agent**

*Context.* The app calls the Claude API with tools that query an order database, then returns a JSON summary that a web page renders while the customer waits. The eval is being built with `/claude-api build-eval`. This note covers side-channel metrics, meaning values that the eval runner logs on each case in addition to the output-quality grade.

*Selection rule.* A metric is picked when it matters for this product flow, and any hard product ceiling counts as such a reason. This flow has one: it must answer in under 10 s.

*Decisions.*

| Metric | Picked | Reason |
|---|---|---|
| Latency | Yes | It is the value that the 10 s ceiling is checked against. |
| Tool-call count | Yes | The team wants to see how many lookups each case takes. |
| Format adherence | Yes | It applies when output is structured, and this output is JSON. |
| Cost | Yes | The team tracks spend per customer request. |
| Output length (words or tokens) | No | The summary has a few fixed fields, so length tells the team little. |

*Where the choice is stored.* The four picked metrics become `perf_fields` in the eval's `_state.json` file.

*Scope.* These picks belong to the lookup flow alone. The same team also runs an overnight job that writes plain-prose digests of order trends. Format adherence would not apply there because the output is unstructured, the 10 s ceiling is absent, and output length might well matter. That job's eval gets its own selection, made from the needs of that flow.